Rosa runs a small ceramics studio and already works with Claude. Spring classes open next month, and she wants help putting together a promotion to fill them. She wonders whether something can be added to Claude specifically for that kind of marketing work.

The Claude marketplace lists a plugin called Intuit Mailchimp, and its stated purpose is short: "Create marketing campaigns." That matches Rosa's job, since a promotion for her classes is a marketing campaign. The listing is at https://claude.com/marketplace/plugins/intuit-mailchimp, and it carries an "Add to Claude" link that opens in a new tab. Rosa can go to that page and follow the link to add Intuit Mailchimp to Claude.